The Claude for M365 data export script can miss data: it handles only older-format stores, may skip one it doesn't recognize, and overwrites a previous export. An IT administrator on Windows covers those gaps by closing all Office apps including Outlook, exporting to a fresh folder outside the Office folder, and then manually copying every folder matching `https_pivot.claude.ai_0*` there before reopening Office. Each `IndexedDB` folder gets its own new subfolder with a note of where it came from, and the whole output is handled as a secret. This backup is step one of restoring the earlier store.